**Tying a process to one conversation is discouraged in MCP**

A client developer using the STDIO transport might be tempted to let the process live exactly as long as one conversation, one thread or one task. The Model Context Protocol (MCP), in its 2026-07-28 revision, advises against this design with a SHOULD NOT addressed to clients. Servers are expected to be ready for requests from multiple tasks, threads or conversations, so none of these units needs to define when the process begins and ends. The rule concerns the lifetime boundary of the stdio process.